`requires_action` and `budget_reached` are the two stop reasons under which a Claude Managed Agents session rejects a `user.message` with a 400. The first means a call is waiting on the client, and the second means the session has paused at its budget. In either state only settle events are accepted, such as `user.tool_confirmation` or `user.custom_tool_result`. One relaxation exists: with async tools, a session that is waiting on the client usually accepts the message.